**Q: Can a single retry policy cover both `storage_not_ready` and `grant_required`? Both look like bucket hiccups to me.**

No, these two Enterprise Frontier Safeguards (EFS) errors call for different responses.

`storage_not_ready` is a 503 error that Messages API requests can return after a workspace gets a bucket. Try again in a minute, and verify the setup before you send real traffic.

`grant_required` can appear when you register a customer's bucket with their user profile ID. The fix there is to contact your Anthropic account team. Never retry the registration without the user profile ID.

A platform that offers EFS to its customers should therefore treat the first as a short wait and the second as an escalation.